**Q: Env var to stop Claude Code checking `rm` targets inside `bash -c '...'`?**

Set `CLAUDE_CODE_DISABLE_INLINE_SHELL_RM_PROMPT=1` in the environment that launches Claude Code:

```bash
export CLAUDE_CODE_DISABLE_INLINE_SHELL_RM_PROMPT=1
claude
```

By default, Claude Code looks inside scripts passed with `-c` to `sh`, `bash`, `zsh`, or a similar POSIX shell, checking whether `rm` or `rmdir` targets a critical path. Critical paths are the directories it protects from those commands, including the filesystem root, your home directory, and your working directory. The variable turns off the check on a critical path typed directly in such a script, like the `~` in `bash -c 'rm -rf ~'`.